The ip-legal portfolio skill in Anthropic's claude-for-legal repository states rules for two non-US trademark systems. Madrid International registrations have a 10-year term renewable at WIPO, though individual designated countries may impose local use or declaration requirements, such as §71 in the US. EUIPO trademarks renew every 10 years and have a 6-month grace period with surcharge. The skill's rules reflect public requirements as of its build date and should be confirmed with the relevant registry.